# What "bound to a different conversation" means in the Claude API

On Claude models with preserved thinking, such as `claude-opus-5-6`, `claude-sonnet-5-6` and `claude-haiku-5-5`, the `thinking` blocks that an application sends back in its history go through a prefix check. The prefix is the content that comes before a block. A block that fails the check can produce this 400 error:

```text
messages.1.content.0: Invalid `signature` in `thinking` block. The block is bound to a different conversation. Remove the block, or set `thinking.block_binding.prefix_mismatch_behavior` to "drop_block".
```

The message opens with the location of the block, here `messages.1.content.0`, and it can continue by naming what changed. There are two kinds of cause. Either content ahead of the block was altered after Claude produced it, or a thinking block that sat between others was omitted or moved.

Two parts of the wording are easy to misread. "A different conversation" refers only to different content in front of the block. Sessions and users are never compared by the prefix check, so the error can appear for one user in one continuous chat. And "Remove the block" understates the job: deleting just the named block is not enough.

A plain retry fails as well. The history being resent still contains whatever the code changed, so the same request meets the same check.

Validity depends on content, which means a recent change can be reversed. When the code puts back what it altered, thinking from before the change becomes valid again. Thinking that Claude produced after the change now fails in its turn. The application has to remove those newer blocks or keep sending `"drop_block"`, the setting named in the error, which makes the API drop invalid thinking and requires the beta header `anthropic-beta: thinking-binding-controls-2026-08-01`.